Approval of an extension SEP starts a follow-up step in SEP-2133, the Final Model Context Protocol extensions proposal created 2025-01-21. The author SHOULD produce a PR that introduces the extension to its extension repository (a repository in the modelcontextprotocol GitHub org with the `ext-` prefix) and adds a reference to it in the main spec. Once approved, the extension MAY also be implemented in additional clients, servers and SDKs.